**Q: New to the Claude API. In a Python chat loop that summarizes old history, what happens on a normal turn, before any summarizing?**

Three things happen, in order. You append the user's text to `messages`, send the list to Claude, and append the reply. Only then do you check whether to compact, which means swapping the history for a summary once token usage passes a threshold. This is the turn from the Claude Cookbook's manual compaction example (November 2025), where `client` is your configured Anthropic Python SDK client and `MODEL` is your model name:

```python
messages.append({"role": "user", "content": user_input})

response = client.messages.create(
    model=MODEL,
    max_tokens=2048,
    messages=messages,
)

messages.append({"role": "assistant", "content": response.content})
```

The assistant entry stores `response.content` as returned. Because it is appended before the check, a summary requested afterward covers the latest reply too.